**We're pushing a mandatory launcher to Claude Code users through managed settings, and I can't log in to every laptop to restart things. Will the old background service just keep running unwrapped forever?**

Only until someone starts a session. The background service reads `CLAUDE_CODE_PROCESS_WRAPPER`, the variable that routes Claude Code's own processes through your launcher, once at startup. After the settings push, the first Claude Code session started on a machine automatically retires a leftover unwrapped on-demand service, with no action from you.

The gap is idle machines: where no new session starts, the unwrapped background service stays until one does. Also remember that versions before v2.1.208 ignore the variable, versions before v2.1.210 ignore the `processWrapper` setting, and Windows machines run unwrapped regardless.